**Won't calling `next(e)` in a Claude Code mod's `.catch` handler run the Bash command twice?**

Not when the guard had already called `next`. Take this handler, where `guard` is your `tool.call` hook:

```javascript
on('tool.call', { tool: ['Bash', 'Monitor'] }, guard).catch(async ($, e, next) => {
  if (next.called) return next(e)
  return { deny: 'The command guard failed, so this command was not run: ' + next.error.kind }
})
```

When `guard` throws or times out, Claude Code calls the handler with the same event. If `guard` had called `next`, the handler's `next(e)` resolves to the result that call already produced, the command isn't run again, and Claude reads that result. If `guard` failed before calling `next`, the handler's `deny` stops the command, and Claude reads the `deny` text.